An e-commerce team asks an agent to migrate thousands of product pages in a single long turn. Roughly an hour in, progress stalls for several minutes and then resumes, with nothing reaching the client to explain the gap. The developer hunts for a timeout to raise.

In self-hosted Claude Managed Agents on Kubernetes and Docker Compose, a sandbox stops after about 1 hour, even in the middle of a turn. No setting changes this limit. The turn continues in a new sandbox, and your client gets no event for the switch.

The new sandbox usually starts within about 2 minutes on Docker Compose and within about 6 minutes on Kubernetes. The team's app should tolerate a quiet stretch of that length without treating the turn as failed, and it can't rely on a notification to detect the handover.